To let Sonnet 4.6 consult Opus 4.6 during a task, a developer calls `client.messages.create` with `model="claude-sonnet-4-6"`, which makes Sonnet the executor, and places this entry in the request's `tools` array, as Anthropic's April 2026 example does:

```python
{
    "type": "advisor_20260301",
    "name": "advisor",
    "model": "claude-opus-4-6",
    "max_uses": 3,
}
```

Here `model` names the advising model and `max_uses` caps advisor calls per request at three. The type `advisor_20260301` identifies the entry as the Claude Platform's advisor tool, which launched in beta.